Marisol runs a florist shop and uses AI in bursts. Some days it saves her an hour, and other days she gets something unusable and can't say where it went wrong. She wants a way to break the work into parts she can check.

Claude Academy's AI Fluency for Small Businesses course teaches the 4D Framework for this. It has four dimensions:

- **Delegation:** decide what is worth handing to AI in the first place.
- **Description:** communicate the vision so the model can act on it.
- **Discernment:** judge what came back, and feed that judgment forward.
- **Diligence:** verify, attribute, and own the final product.

When a wedding proposal draft disappoints her, Marisol can ask four questions. Was this task worth handing off? Did she explain what she wanted? Did she judge the draft and use that judgment in her next request? Did she verify the final version before sending it?